**Odd behavior in Claude Managed Agents: `web_fetch` errors on some URLs and `web_search` results look thin. The environment uses `limited` networking. Related?**

Very likely. Under `limited` networking, the environment's `allowed_hosts` list also applies to `web_search` and `web_fetch`, even though both tools run on Anthropic's servers and not inside your container.

The two tools show it differently. A `web_fetch` call for a URL on a host that `allowed_hosts` does not match returns an error result to the agent. `web_search` omits results from hosts that the list does not match, which explains the thin output. Check your entries against the matching rules: `example.com` matches only that exact host, and `*.example.com` matches subdomains but not `example.com`. `unrestricted` networking and self-hosted environments do not limit these tools.